Automated code review came first and a command-following coding agent came later in the product history of Bito, a maker of AI developer tools. The review tool, which in CEO Amar Goel's words handles "a detailed code review like a human," is the AI Code Review Agent. The later and more advanced tool, an agent that Goel said takes complex commands and acts for the developer, is Bito Wingman.